`ttlMs`, the time-to-live hint on cacheable results in the Model Context Protocol (MCP) specification version 2026-07-28, MUST be `>= 0` when a server provides it. A positive value means the client SHOULD regard the result as fresh for that many milliseconds after receiving it. This `tools/list` result stays fresh for 5 minutes:

```
{ tools: [...], ttlMs: 300000 }
```

With a value of `0`, the response SHOULD be considered immediately stale, and the client MAY re-fetch each time it needs the result.